The Design plugin in `anthropics/knowledge-work-plugins` includes six skills. A skill here is domain knowledge that Claude uses automatically when it is relevant, in contrast to a slash command, which the user invokes explicitly. The six are named `design-critique`, `design-system-management`, `ux-writing`, `accessibility-review`, `user-research` and `design-handoff`. The plugin is designed primarily for Cowork, Anthropic's agentic desktop application, and works in Claude Code too.